**I run analytics for our org and want to see what each person did on a particular day. Does Anthropic's API have something per-user, or only org-wide totals?**

There is a per-user view. Anthropic's beta organization analytics API includes an endpoint called List User Activity, which returns activity broken out by user for a given day. You call it with a GET request:

```
GET /v1/organizations/analytics/users
```

Results come back with cursor-based pagination, meaning you move through the list of users in pages by following a cursor, a marker for your position in the results. Keep in mind that this endpoint belongs to the beta portion of the API.